**Decision guide: how JAKALA chooses a surface and a model**

JAKALA, headquartered in Milan with more than 3,600 people in 30+ countries, serves banking, insurance, and telco clients alongside luxury hospitality, cruise, and education. Anthropic's case study records three choices it made in bringing Claude to those clients.

**Which provider?** JAKALA picked Claude after evaluating leading frontier models. The reasons it gave were good reasoning over long, messy client data, markedly more consistent behavior in multi-step tool-calling workflows, and a safety and steerability posture matching what regulated clients expect. The case study does not say which Claude version was evaluated. Marco Di Dio Roccazzella, Global Managing Director of the Data and AI Business Line, said: "Claude refuses cleanly, asks for clarification rather than guessing, and is auditable in the way our regulated clients in banking, insurance, and telco genuinely require."

**Which access surface?** The client's infrastructure decides. The three options are Claude on Amazon Bedrock, Claude on Google Cloud Agent Platform, and the Claude Platform directly with the API. Di Dio Roccazzella explained that most of JAKALA's enterprise clients had already settled AI procurement, security review, and data-governance frameworks around AWS or GCP. Using Bedrock or Google's Agent Platform inherited those controls, and in regulated verticals he said this collapsed a process that historically took months into weeks.

**Which model for which step?** At the time of the case study, agents built on the Claude Agent SDK followed this pattern:

| If the step is | JAKALA used |
|---|---|
| The most demanding analytical work | Claude Opus 4.6 |
| An agentic workflow, by default | Claude Sonnet 4.6 |
| High-volume and latency-sensitive | Claude Haiku 4.5 |